**I'm a bit nervous about handing my Lovable project to an assistant. Could the Lovable plugin for Claude Code burn through credits, publish something half-finished, or alter my tables without my say-so?**

The Lovable plugin has built-in safety prompts for those three situations. You are asked to confirm before it spends build credits. You are asked again before it publishes to a public URL. And it requests confirmation before executing any SQL that writes data or alters the database schema, meaning the structure of your tables. Those three checkpoints, on spending, on public publishing and on write or schema-altering SQL, are the ones the plugin's marketplace listing describes.